Nineteen models can have their older context summarized automatically by the Claude API at a token threshold. From the Haiku family they are `claude-haiku-4-5-20251001` and `claude-haiku-5-5`. Sonnet contributes `claude-sonnet-4-6`, `claude-sonnet-5`, `claude-sonnet-5-5` and `claude-sonnet-5-6`. The Opus models are `claude-opus-4-6`, `claude-opus-4-7`, `claude-opus-4-8`, `claude-opus-5`, `claude-opus-5-5` and `claude-opus-5-6`. The rest are `claude-mythos-preview`, `claude-mythos-5`, `claude-mythos-5-1`, `claude-mythos-5-2`, `claude-fable-5`, `claude-fable-5-1` and `claude-fable-5-2`. The feature that all of them support is threshold compaction, which is in beta.